**Is there anything for Claude that can search news coverage and social media? I saw Meltwater mentioned somewhere.**

Yes. Meltwater is a plugin listed on the Claude marketplace, at claude.com/marketplace/plugins/meltwater. Its one-line description there reads "Search and analyze billions of news articles and social posts." The listing carries an "Add to Claude" link, and it describes the Meltwater MCP server, which connects AI tools and workflows to Meltwater's media and social intelligence. One condition applies before you try it: the listing states that the plugin requires an active Meltwater subscription.